City road crews use a pothole-repair planner whose main agent delegates each district to a helper. A supervisor's screen still asks permission to book a truck for a district whose helper stopped an hour ago, and no result for that request ever appeared.

In Claude Managed Agents such helpers are subagents, each tracked by a `session_thread_id`. When the server closes a subagent's call, the session stream may show nothing but the thread's status change. Anthropic's Python reference loop (Python 3.11+, `anthropic` 2.19.0+) cleans up on those events:

```python
case "session.thread_status_idle":
    if event.stop_reason.type != "requires_action":
        drop_thread(event.session_thread_id)
case "session.thread_status_terminated":
    drop_thread(event.session_thread_id)
```

```python
def drop_thread(thread_id: str) -> None:
    for call in list(calls.values()):
        if call.session_thread_id == thread_id:
            del calls[call.id]
```

A terminated thread always loses its pending calls, and the loop then cancels their prompts. An idle thread loses them too, except when its stop reason is `requires_action`.